**The `tools` array on a continuation request**

`tools` lists the tool definitions in a Claude API Messages request. In programmatic tool calling, where Claude's code calls your tools through the code execution tool (`code_execution_20260120` or later), the continuation request that returns a tool result should repeat the original request's `tools` array. The code execution tool has to be present for the paused code to resume. The definitions sent also become the ones Claude and the running code can use for the rest of the turn. Python SDK, with `original_tools` as the first request's list and `messages` as history plus result:

```python
response = client.messages.create(
    model="claude-opus-5-6",
    max_tokens=4096,
    container="container_xyz789",
    messages=messages,
    tools=original_tools,
)
```